**Is locking billing to customer tokens worth it?**

*All our Linked billing traffic now uses each customer's own access token. My teammate wants to shut off the service account's ability to bill them. Pros and cons?*

That ability is operator-only authentication, the default in Linked billing (Claude Platform OAuth, beta), and with all traffic migrated you can turn it off. The gain: only a customer's own access token can bill them, so a bug naming the wrong user profile can't charge the wrong customer.

The cost is that every customer's requests depend on refreshes. Lose a customer's refresh token and you can't bill them until they link again. Anything that halts refreshes, such as turning off **Offline access** or clearing the default workspace, makes all customers' requests fail as their access tokens expire.